A product manager with a finance background is trying the Deal Desk app and asks how anyone can tell the research agent when its analysis counts as finished, and how the result gets checked. According to the Deal Desk starter README from Anthropic's Claude Managed Agents workshop, a `user.define_outcome` event declares what done looks like for a session. It is sent with `client.beta.sessions.events.send()` from the same route that handles chat messages, `app/api/steer/[id]/route.ts`, and the UI lets users define outcomes inline. A grader then emits `agent.outcome_evaluated` events. Deal Desk's interface takes those events and renders them as the graded investment thesis for the fictitious companies under study.